Two groups of tools work in a `claude plugin eval` run without any grant. One is mocked MCP tools, meaning tools whose answers come from a mock file in place of the real server. The other is read-only tools drawn from this set: `Read`, `Glob`, `Grep`, `Skill`, `Agent`, `TodoWrite`, `TaskCreate`, `TaskGet`, `TaskList`, `TaskUpdate`, and `TaskStop`. Claude Code pre-approves those the case names in its `allowed_tools` field, though the three file tools don't thereby cover every path on the machine. Plugin evals need Claude Code v2.1.269 or later.